Unbounce Landing Page Builder is a plugin in the Claude marketplace, listed at claude.com/marketplace/plugins/unbounce-landing-page-builder. Its listing describes the plugin's job in one line: "Author and manage Unbounce landing pages through Unbounce MCP." The listing page carries an "Add to Claude" link and shows what the plugin includes, namely an Unbounce connector and four skills for working through Unbounce MCP.